Qualified accounts on Claude Enterprise can get zero data retention (ZDR) for Claude Code, but legacy zero data retention (Legacy ZDR) is not the route, because that arrangement leaves out Claude Code on Claude Enterprise. A dedicated offering exists instead, and it takes separate enablement by Anthropic. Accounts that do not qualify cannot use it. The details are in the Claude Code ZDR documentation (https://code.claude.com/docs/en/zero-data-retention), which is relevant to Claude Enterprise organizations and to no others.